Weeks after typing out a tool schema by hand, a TypeScript developer at a surveying firm sees her server refuse a call that fits the schema perfectly. The license number came in as "PE 46196". Her schema calls the field a plain string, while her validator, the code that checks every tool call, demands PE- followed by five digits.

Strict tool use in the Claude Messages API (`strict: true` on the tool) makes Claude's input match the schema and nothing more, so the schema has to say what the validator says. A handwritten schema drifts away from the validator, and a call can then pass one and fail the other. The recommended practice is to write the rules once, in the validator, and generate the schema from it. In TypeScript the validator is usually written with Zod; in Python it is usually a Pydantic class.